**Q: I noticed an `update` skill in the productivity plugin in Anthropic's knowledge-work-plugins repo. What's it for?**

It syncs your tasks and refreshes the plugin's workplace memory from your current activity. The productivity plugin, in the GitHub repository anthropics/knowledge-work-plugins, keeps a markdown task list called `TASKS.md` and a memory of your people, projects and terminology, and `update` keeps both current. The skill's description names four uses: pulling new assignments from your project tracker into `TASKS.md`, triaging stale or overdue tasks, filling memory gaps for people or projects it doesn't know, and running a comprehensive scan to catch todos buried in chat and email.